**How to record, stream or transcribe a session**

Recording a session, streaming it live and transcribing its speech are separate features in the Zoom Video SDK for Linux, so each is reached through a different helper on the SDK object. To start recording, call `getRecordingHelper()->startCloudRecording()`. A live stream begins with `getLiveStreamHelper()->startLiveStream()`. Transcription is switched on by `getLiveTranscriptionHelper()->startLiveTranscription()`.

```cpp
IZoomVideoSDKRecordingHelper* rec = sdk->getRecordingHelper();
IZoomVideoSDKLiveStreamHelper* stream = sdk->getLiveStreamHelper();
IZoomVideoSDKLiveTranscriptionHelper* trans = sdk->getLiveTranscriptionHelper();
```